Chess players on a PHP coaching site watch Claude's move-by-move analysis stream in. A Guzzle `'timeout'` is already set, and it catches the cases where nothing starts. It does nothing when the analysis begins and then goes quiet partway through the middlegame.

These are two separate waits, and for `createStream()` in the Claude API PHP SDK each has its own Guzzle option. `'timeout'` limits only the wait for the response to begin. `'read_timeout'` limits a stall in the middle of the stream. Per request, both go on the client passed as `'streamingTransporter'`, which also needs `'stream' => true`:

```php
use GuzzleHttp\Client as GuzzleClient;

$requestOptions = [
    'streamingTransporter' => new GuzzleClient([
        'timeout' => 5.0,
        'read_timeout' => 5.0,
        'stream' => true,
    ]),
];
```

Pass this array as `requestOptions:`. A `'read_timeout'` error comes from the HTTP client, not from the SDK, so the error handling has to expect it from there.